A locksmith-dispatch service is moving its organization webhook setup from an admin's laptop to an automated pipeline. Both credentials have `org:admin` as their only OAuth scope, so the engineer expects them to be interchangeable.

For the Anthropic Terraform provider they differ in one respect. A login with only `org:admin` isn't tied to a workspace. A federation token with only that scope is tied to one, and for the token to manage organization webhooks, that workspace must be the organization's default workspace.

The provider block can't settle this, since a block using such a token can't set `workspace_id`. The token's workspace comes from the federation side: it is the rule's workspace or, when the rule covers all workspaces or more than one, the workspace in the profile file's own `workspace_id` setting. The engineer needs whichever of these applies to point at the default workspace.